**Why is `MAX_RETRIES = 3` held up as good while `RETRIES = 5` is called bad?**

*Both look like arbitrary numbers to me.*

What separates them is the written rationale. In Anthropic's examples for Agent Skill scripts, the good constants explain themselves:

```python
# HTTP requests typically complete within 30 seconds
# Longer timeout accounts for slow connections
REQUEST_TIMEOUT = 30

# Three retries balances reliability versus speed
# Most intermittent failures resolve by the second retry
MAX_RETRIES = 3
```

`RETRIES = 5` and `TIMEOUT = 47` arrive with no reasoning at all. Unexplained settings like those are "voodoo constants", a term tied to Ousterhout's law. The concern for Skills is practical: when the author doesn't know the right value, it's unclear how Claude would determine it. Justify and document each configuration parameter where you define it.